If keeping user friction low is a priority for a Zoom Virtual Agent web embed, the campaign embed is the preferred choice over an entry ID. These are the two chat launch options for the Zoom Virtual Agent SDK on the web that the Zoom plugin for Claude addresses. The recommendation comes from that partner-built plugin, hosted in Anthropic's knowledge-work-plugins repository, and appears in the hard guardrails of its `virtual-agent/web` skill.